**Decision guide: upstream and model list for the Claude apps gateway**

An upstream is the provider to which the Claude apps gateway forwards Claude Code's model requests. Three questions shape this part of `gateway.yaml`.

**Which provider do you hold access for?** The gateway can use Amazon Bedrock credentials, Claude Platform on AWS credentials, Google Cloud credentials, a Microsoft Foundry resource or an Anthropic API key. The quickstart path is written for Bedrock: register an OAuth client in the identity provider, provision PostgreSQL, write `gateway.yaml`, run the gateway with Postgres under Docker Compose, then verify sign-in end to end. For a different provider, follow that path and replace the `upstreams` block.

**If it is Bedrock, is the account ready?** Two conditions apply.

- The AWS principal holds both `bedrock:InvokeModel` and `bedrock:InvokeModelWithResponseStream`, granted on two sets of ARNs: `inference-profile/us.anthropic.*` and the underlying `foundation-model/anthropic.*`.
- Anthropic's one-time use case form has been submitted for the account through the Bedrock console's Model catalog.

**Is the built-in model catalog enough?** With `auto_include_builtin_models: true`, the gateway translates model names for each upstream automatically. The catalog turns `claude-opus-4-8` into `us.anthropic.claude-opus-4-8`, for instance.

| Your situation | Configuration |
| - | - |
| The built-in catalog covers your models | Keep `auto_include_builtin_models: true` |
| Only specific models should be exposed | Set it to false and add a `models:` list |
| Provisioned-throughput ARNs | Add a `models` block |
| Non-US regions | Add a `models` block |
| Opus 5.6 and Sonnet 5.6 | Add a `models` block |